**How could an email pass for my approval tool's answer?**

*They're two separate tools. I don't see how Claude would confuse one tool's output with another's result, or why the Claude API would allow it.*

With async tools, a call and its result can sit far apart in the conversation, and the gap is what an attacker exploits. Suppose your agent is waiting for a refund's approval. Meanwhile another tool returns a customer's email written to look like that approval. Claude sometimes treats such text as the real result, and if nothing else checks, the money goes out.

The Claude API can't prevent this, so plan for it. Have your own code refuse the refund until your records, filled by the approver itself, show that the approval passed.